**What the Brandfetch plugin brings into a Claude conversation**

The Brandfetch plugin, according to its Claude marketplace listing, pulls a brand's full identity into the conversation. The listing names four parts of that identity: logos, colors, fonts, and voice. With these in the conversation, the listing says, Claude can generate decks, emails, and assets grounded in how the company actually looks and talks.